**Q: Half my contractors get paid through PayPal or Stripe. I gather the tax-season-organizer skill leaves it to my accountant whether they need a 1099-NEC too. True?**

A: True. According to the skill, which is part of Anthropic's Small Business plugin, PayPal and Stripe issue their own 1099-K forms. In the 1099-NEC candidates table, any payee paid via PayPal or Stripe is flagged with a note that the platform may issue its own 1099-K. A separate payment processor note then says the accountant should confirm whether a 1099-NEC is also needed for contractors paid exclusively through those platforms. Confirming how the 1099-K overlap is handled also appears on the package's next steps checklist for the accountant.